A solar-installer's software team wants to switch its energy-report agent back on and watch it sit still until someone sends a test message. Their plan is simply to send nothing.

Silence isn't enough on a self-hosted Claude Managed Agents server. After an unpause, the agent's own sessions do wait for a message or for the answer to an open call; custom tool calls and calls awaiting approval can stay open at `paused`. Three things can start work anyway. A coordinator's session, where another agent uses this one as a subagent, can run its work at once. Scheduled deployments start sessions again. A workflow run that ends, for example at its time limit, can start a turn with no message.

Before unpausing, the team pauses or archives the scheduled deployments it doesn't want, ends each session's runs, and waits until they leave the list of open runs.